**Q: We enforced SSO before migrating identity providers. Now that the new connection is live, Claude enforces it again automatically, right?**

No. In a Claude or Claude Console organization, Require SSO stays off after an identity provider switch until an administrator turns it back on. The settings "Require SSO for Claude" and "Require SSO for Console" are turned off before the old single sign-on (SSO) connection is deleted, and setting up the new provider does not restore them.

Test the new connection first, then turn Require SSO back on if your organization required it before the switch. Until you do, people with an email address on your verified domains can still sign in via email link.